An unattended Claude Code session that needs more than 15 retries runs into a limit set in release 2.1.186 on June 22, 2026, when `CLAUDE_CODE_MAX_RETRIES` was capped at that number. The release named a different environment variable for unattended use. Release 2.1.199 (July 2, 2026) then had that variable remove the 15-retry cap and raise the default retry count for non-capacity transient errors to 300. The variable is `CLAUDE_CODE_RETRY_WATCHDOG`.